Where to run a command, and under which name, depends on how the Claude Enterprise MCP tunnel was installed. Absent a step saying otherwise, Docker Compose work happens in that install's deployment directory. An install with its own name substitutes it for `mcp-tunnel` throughout the upgrade. When a step offers nothing specific for Argo CD, `kubectl apply` or Kustomize, the instructions to follow are the Helm ones, whose commands assume `values.yaml`.